`agent.surface` and `agent.vendor` are two labels on every span that Office agents send to a custom OpenTelemetry collector. `agent.surface` identifies the Office application: `sheet` for Excel, `doc` for Word, `slide` for PowerPoint and `mail` for Outlook. `agent.vendor` identifies the platform and has the value `m`, for Microsoft. The two are intended as the primary dimensions for filtering traces and building dashboards.